**In-place plugins from a local marketplace as protected paths**

An enabled plugin that loads in place from a local marketplace has its folder treated as a protected path in Claude Code v2.1.339 or later, so each permission mode applies its protected-path rule to writes there. When you start Claude Code inside that folder, the plugin's components are what is protected. In `plan` mode, when protected-path writes are routed to the classifier model, an edit to the plugin's files can prompt you instead.